**Q: Beginner question. I keep seeing that resumption tokens belong to an "organization and workspace," but I call `claude-haiku-5-5` through Claude Models on Google Cloud (Google managed). What do those terms map to for me?**

They both map to your Google Cloud project. In Resumable Messages, a beta feature, a resumption token is the value a paused response returns so that a later request can continue the turn. The general rule is that only the organization and workspace that received a token can use it. On Claude Models on Google Cloud (Google managed), the project takes the place of that pair, so the resuming request has to come from the project that received the token.

Time limits apply as well: a resumption token expires 24 hours after the response that returned it.